**Missing fields and null group names in artifact analytics**

A row from the Claude API's Get Artifact Activity endpoint (`/v1/organizations/analytics/artifacts`) that lacks a user, product or group identifier came from a request that did not group by that dimension; `user_id`, `product` and `rbac_group_id` each appear only after the matching `group_by[]` entry. A null display name on a per-group row means the group was deleted or its name could not be resolved. Since `rbac_group_name` can be null in this way, the stable key for identifying a group is `rbac_group_id`.